**Q: I wrote a `can_use_tool` callback for my Python Agent SDK app and put a print statement in it, but Claude edits files and reads stuff without it ever firing. I thought it ran on every tool call. Is it broken?**

It is probably working as designed. The `can_use_tool` callback in the Python Agent SDK stands in for the interactive permission prompt, so the SDK calls it only when the permission evaluation flow resolves to a prompt. A call that was already approved runs without it. Approval can come from an `allowed_tools` entry, a settings allow rule, or the permission mode.

```python
options = ClaudeAgentOptions(
    permission_mode="acceptEdits",
    allowed_tools=["Read", "Grep", "Glob"],
)
```

With these options, file edits that `acceptEdits` approves and calls that the `allowed_tools` entries approve never reach your callback. A `PreToolUse` hook does run for them.